On Monday morning an in-house lawyer opens two files. One is her own draft with thirty margin notes from colleagues. The other is a vendor contract that came back from the other side covered in marked-up changes. She has a call in an hour.

Claude for Word, the Word add-in on Pro, Max, Team, and Enterprise plans, has a capability for each file. In the draft, she asks Claude to work through the comment threads: Claude edits the anchored text, meaning the passage that a comment is attached to, and replies in the thread with what it changed. In the vendor contract, she asks Claude to summarize the counterparty redlines, the revisions made by the other party, and Claude flags the ones worth pushing back on.